**Two situations to watch when working with AI**

Someone who needs a concise answer and has little time is the person most exposed to one fingerprint of fine-tuning, and someone who wants a frank assessment of their work is most exposed to another. Claude Academy's lesson "How AI Gets Its Character" matches each situation to a tendency. The need for brevity under time pressure is where verbosity is likeliest to hurt, and the hope for honest feedback is where sycophancy is.